**Our nightly report job on the Claude API sometimes comes back empty with a refusal, and nothing else gets tried. Did we misconfigure something?**

Probably not, because that is the default. When a model such as Claude Fable 5.2 (`claude-fable-5-2`) declines a request on policy grounds, the request stops there with `stop_reason: "refusal"`. No second model is tried unless your request asks for one.

The opt-in is the server-side `fallbacks` parameter, a beta feature that names another model to handle a declined request. The Batches API rejects `fallbacks`, so check whether your nightly job runs through it. The parameter is also unavailable on Amazon Bedrock, Vertex AI and Microsoft Foundry, where you register the Python SDK's client-side `BetaRefusalFallbackMiddleware` on the client instead.